**Path parameters of Remove Federation Rule Workspace**

Remove Federation Rule Workspace, a beta Claude API endpoint for disabling a workload identity federation rule in a workspace, takes two path parameters, both strings:

- `federation_rule_id` is the ID of the federation rule.
- `workspace_id` is the ID of the workspace to disable the rule for.

They appear in the URL in that order:

```
DELETE /v1/organizations/federation_rules/{federation_rule_id}/workspaces/{workspace_id}
```